# The prefix check compares content, not identity

The prefix check is the part of preserved thinking that produces the Claude API's 400 error "The block is bound to a different conversation." It applies on models such as `claude-haiku-5-5` and `claude-opus-5-5`. Its subject is the content that comes before a thinking block. Sessions and users play no part in the comparison, so the words "a different conversation" should be read as "different content ahead of this block." When debugging, look at what your code sent before the rejected block and how that differs from what it sent when Claude produced the block.